**Disconnects, restarts and subagents under MCP sessions**

After a dropped connection or an application restart, a Model Context Protocol (MCP) client in early 2026 almost never picked its earlier session back up. Agents spawned by a parent agent faced a similar uncertainty, since nothing established whether such a subagent used the parent's session or a separate one. SEP-2567, created on 2026-03-11 and titled "Sessionless MCP via Explicit State Handles," is the proposal that reported both conditions.